**We pipe support tickets from the public into sessions on self-hosted Claude Managed Agents, and some have image links attached as `url` sources. Do my server's web and MCP settings filter those?**

They don't. Images and documents sent by URL fall outside the web and MCP settings of a self-hosted Claude Managed Agents server. The Claude API can load them from any site, and that stays true when web tools are turned off.

The risk is that a URL can carry data to the site that it names. Public tickets are an untrusted source, so your application should check each URL in those messages before it sends them to a session. An organization admin can also turn off images and PDFs by URL in the Claude Console, for the organization that your server's Developer API key belongs to.